To let Claude explore proteins that come from genomes and metagenomes deposited in public sequence archives, the Claude marketplace offers a plugin with read-only access to a database of such proteins. Claude can read from that database through the plugin but has no way to write to it. The plugin is called mgdb, a name that stands for metagenomic database.